The advisor strategy is Anthropic's name for a way of building agents with two Claude models: Opus serves as the advisor, which gives guidance, and Sonnet or Haiku serves as the executor, which runs the task. Anthropic says the pairing brings near Opus-level intelligence to agents while keeping costs near Sonnet levels. In its April 9, 2026 announcement, whose evaluations used Opus 4.6, Sonnet 4.6 and Haiku 4.5, the company wrote that developers who wanted to balance intelligence and cost had converged on this pattern.